`org_creation_blocked`, `org_deletion_requested` and `org_deleted_via_bulk` are Claude Compliance API activity types about an organization's lifecycle. `org_creation_blocked` means the creation of an organization was blocked. `org_deletion_requested` means deletion of the organization was requested. `org_deleted_via_bulk` means the organization was deleted through a bulk operation. Each is an accepted value of `activity_types[]` on `GET /v1/compliance/activities`.